**Checklist for a Zoom Meeting SDK web integration**

Each item below reflects the guidance in `build-zoom-meeting-sdk-app`, the Meeting SDK reference skill of the partner-built Zoom plugin for Claude.

*Accounts and tools*

- A Zoom app exists and has Meeting SDK credentials.
- The SDK Key and Secret have been obtained from Marketplace.
- A development environment is ready for the target platform. The skill names eight: Web, Android, iOS, macOS, Unreal, Electron, Linux and Windows.

*Server*

- A backend is in place, which the skill says is required for production.
- The SDK Secret appears nowhere in client code. The skill's wording is "Never expose SDK Secret in client code."
- Signatures are generated server-side. The skill's Node.js example does this in a `POST /api/signature` endpoint that reads `meetingNumber` and `role` from the request body and responds with the signature and `sdkKey`.

*Styles*

- The stylesheet has no global reset, because a rule like `* { margin: 0; }` breaks Zoom's UI.
- The app's rules are scoped to its own container, as in `.your-app, .your-app * { box-sizing: border-box; }`.

*Where to turn for help*

- Questions about OAuth or signatures go to the `zoom-oauth` skill, which covers authentication flows.
- If pre-join diagnostics are needed on the web, the `probe-sdk` skill is used before Meeting SDK init and join, so that devices and networks with low readiness can be gated.
- When something fails, the 5-Minute Runbook in `RUNBOOK.md` comes before deep debugging.